**A whole-request `timeout` also limits streams in the Anthropic Java SDK**

A `timeout` set for the whole request in the Anthropic Java SDK applies to streaming Claude API calls too. Any stream that runs longer than the given duration is ended. With the options below, a stream cannot outlast 30 seconds:

```java
RequestOptions.builder()
    .timeout(Duration.ofSeconds(30))
    .build()
```

This cap on total length differs from the 5-minute default limit on time spent with no data.